Halting Claude mid-reply in a Slack channel thread does not cost the thread its context. The session is kept, a line from Claude names the person who halted it, and a later `@Claude` mention in that thread either resumes the work or gives a new instruction. The Claude Tag control for this is **Stop**, found on the working indicator at the thread's bottom. It exists in channel threads and is absent from DMs.